A hospital group's infrastructure lead is sketching a deployment and wants to know which machine will actually execute the shell commands her agents issue, and how work gets from Anthropic to her servers.

The openshell-policy reference in anthropics/claude-quickstarts (`managed-agents/self-hosted-sandboxes/openshell-policy`) splits the job in two. The Claude Managed Agents API runs at Anthropic and handles agents, sessions and the agent loop. It never runs agent code. Each session's tools run instead in an NVIDIA OpenShell sandbox on her own sandbox host.

Work arrives there through `start.sh`. That script runs the poller from the neighbouring `../openshell` quickstart, and the poller claims sessions from the worker environment using the environment key. `start.sh` runs it with this setting, which plugs in the hook that decides whether a session may proceed:

```
ON_WORK_HOOK=dispatcher/hook.sh
```